After a `navigate` call loads a different page, the tab's address and title are no longer what Claude last saw. In the Claude API's browser use tool (`browser_toolset_20260801`), that is one of four triggers for reporting: a changed title or URL, a changed set of open tabs, a new active tab, or side effects for `state_changes`. The report is a `browser_state` content block with the complete `tabs` inventory. If none of the triggers applies, a member outside `new_tab`, `switch_tab`, `close_tab` and `list_tabs` may return its result without the block.